A language teacher who codes on weekends wants a practice template that opens with a sample exchange, a learner's line followed by a tutor's reply. So far he has typed "Student:" and "Tutor:" into one long string. The Model Context Protocol (MCP), version 2026-07-28, marks speakers directly in `PromptMessage`, the structure for each message inside a server's prompt template.

A `PromptMessage` has a `role`, either "user" or "assistant", to indicate who is speaking. It also has `content`, which takes one of five types: `text`, `image`, `audio`, `resource_link` (a URI the client can fetch) or `resource` (an embedded resource).

```json
"messages": [
  { "role": "user", "content": { "type": "text", "text": "Where is the station?" } },
  { "role": "assistant", "content": { "type": "text", "text": "Two streets ahead, on the left." } }
]
```

His server returns this array in its response to `prompts/get`.